A bike shop owner charts daily repair orders. Days with no orders have no row in her records, and the line glides over them as if business had been steady.

According to the graphing skill in the claude-tag-data-viz plugin (GitHub repository anthropics/claude-tag-plugins), a timeseries with missing days misleads on a continuous axis. The skill's `chartkit` library includes the helper `zero_fill_days(pairs)`, which fills the missing days with zero. It fits her repair orders, because a missing day there means no events happened.

The skill also says to skip the helper "when zeros would be the lie", meaning the gaps come from sparse sampling rather than an absence of events. If she counts inner tubes in stock only on some days, the uncounted days are unknown, and zeros would misreport them.